**Q: Which kinds of Claude Code skills belong in the repo itself?**

Three kinds fit especially well when committed to the repository under `.claude/skills`. Team coding standards are one, since everybody who clones the project receives the same skill. Project-specific workflows are another. The third is any skill that references the structure of your codebase, such as one that points to particular directories in that project. If a skill isn't very project-specific and could help community members outside your immediate team, a Claude Code plugin distributed through a marketplace is the better fit.